**Does the Claude app on my laptop end up holding a token that can call Microsoft Graph as me?**

No. For work or school accounts, the Microsoft 365 connector for Claude uses OAuth 2.0 On-Behalf-Of (OBO), a delegated authentication standard, in two stages. First you authenticate and obtain an access token for the connector's MCP server, with Proof Key for Code Exchange (PKCE) guarding against interception of the authorization code. The MCP server then exchanges that token for Microsoft Graph API access using confidential client credentials.

Only the MCP server can access and use those OBO tokens; neither you nor your Claude client can. Access and refresh tokens are encrypted while the Claude backend caches them.